**The narrow meaning of `completed`**

`{"type": "completed"}` means only that the workflow finished running. It is a `result` of a workflow run in Claude Managed Agents (beta), where a workflow is a program the agent wrote to run many agents, each in its own thread. The result is not a success check: work on threads may have failed, or a thread may not have been created. To find failed work, read the events of each of the run's threads.